For three days, a solar-panel installer's quote-drafting assistant was down because an administrator had removed Anthropic from the list of parties allowed to use the company's encryption key. The developer asks what putting the permission back will repair.

The company uses customer-managed encryption keys (CMEK), holding the key in its own key management service (KMS). A key that is disabled, or that Anthropic has lost access to, is Unavailable. Re-enabling it or restoring Anthropic's access returns it to In use and brings back access to the data it protects.

Two things stay unrepaired. Requests that failed while the key was out of use aren't retried, so the app has to submit those quotes again. Disabling a key also doesn't pause retention periods, so the developer shouldn't treat the downtime as time off the retention clock.